Working over SSH on a remote machine, a video editor tries to sign in to his ad-generation tool. The browser page loads, but the terminal keeps waiting and never receives anything.

The QuickDesign CLI (`@quickdesign/cli`) normally passes the token from the browser to `quickdesign login` over a loopback handshake, a connection back to localhost. Some environments can't deliver it that way: corporate VPNs, containers, remote SSH sessions, and browsers that block HTTPS→localhost requests.

For these cases `quickdesign login` runs a manual paste fallback in parallel. While the command is running, the browser tab also displays the access token in a copy box. The editor copies it, pastes it into the same terminal where `login` is waiting, and presses Enter, and the CLI accepts the token directly. Both paths stay open at once. Whichever finishes first wins, and the other is cancelled cleanly.